To shrink its requests, a crossword construction assistant on `claude-opus-5-6` started discarding the shortest thinking blocks (Claude's returned reasoning) from the middle of each chat while keeping the rest. The Claude API now rejects those chats with a 400 error saying a block "is bound to a different conversation".

Preserved thinking on Claude Platform explains it. Every thinking block is tied to the content that stood ahead of it when Claude produced it, and a prefix check tests that tie when the block is sent back. The check fails if something before the block changed afterward, or if a thinking block between others was left out or moved. The size-saving filter does the second thing.

Resending can't help, because the history still has the gap. The long-term fix is append-only code that leaves earlier content, thinking blocks included, as it was.